Bain & Company and Anthropic were already working together on client engagements across multiple industries when they announced their partnership on August 25, 2026. Looking ahead from that date, the two firms expected to expand their collaboration, as the partnership developed, wherever the highest-value opportunities exist. The expansion was stated as an expectation of the firms.